A computer science student named Mateo is writing his first Terraform configuration for a robotics club. He wants to list the club's accounts for automated jobs and wonders what he has to fill in before the lookup will work.

The schema has nothing that he must fill in. In the Anthropic Terraform provider (public beta), the `anthropic_service_accounts` data source lists no required arguments, so an empty block is a complete declaration:

```hcl
data "anthropic_service_accounts" "club" {}
```

Two optional arguments adjust the result. `include_archived` is a Boolean that includes archived resources and defaults to false. `max_items` is a Number that caps how many items are fetched; left unset or set to 0, it fetches all of them. Should Mateo want both, he can write:

```hcl
data "anthropic_service_accounts" "club" {
  include_archived = true
  max_items        = 10
}
```

Either way, the results arrive in the read-only `items` list.